A retired bus mechanic owns a little of everything through Public: some company shares, a few bonds, an options position and a small amount of cryptocurrency. He doubts that one Claude add-on could cover such a mix. The Public Holdings connector in the Claude marketplace spans four asset classes: equities, options, bonds and crypto. Across those four, it lets a user do three things from inside Claude. The first is checking holdings, so he can see what he owns. The second is researching assets, which suits the bond he is curious about. The third is preflighting trades, the connector's term for checking a trade in advance. His shares, bonds, options and crypto all fall within what the connector covers.